A product manager at a mail startup is reviewing a plan and wants to see what people actually asked for, since a summary could blur the details. The html-plan plugin (in the GitHub repository anthropics/claude-plugins-community) produces a plan as one HTML page, and its `doc-quote` block shows who asked for a change in their own words. Attributes record the origin: `via` for the channel, `from` for the person, `at` for a date and `href` for a link.

```html
<doc-quote via="prompt" from="the user">add send later to the composer… it must never go out early</doc-quote>
<doc-quote via="github" from="dana" at="2026-03-02" href="https://…">…</doc-quote>
```

The html-plan blocks reference sets two rules for the text inside. It must be quoted, never paraphrased, and a long request is shortened by trimming it with `…`.